Should the on-call engineer at a building-permit helper look at key permissions or at connectivity? Claude requests are failing, and her dashboard shows only "request error."

In a workspace that uses a customer-managed encryption key (CMEK) on the Claude API, the Messages API error separates the cases:

| Error | Meaning for the workspace |
| --- | --- |
| `cmek_key_disabled` | The key management service (KMS) refuses Anthropic. |
| `cmek_key_network_blocked` | The KMS refuses Anthropic. |
| `cmek_key_unreachable` | Anthropic can't reach the KMS. |

Despite the word "network," `cmek_key_network_blocked` belongs with the refusals. Showing the exact error on the dashboard gives her the direction at a glance, and these are the same errors to watch when checking workspaces after an `external_key.failed` organization webhook event (beta). An error can last a few minutes after a fix, so one failure right after a repair doesn't prove the repair wrong.